**Size of a prompt evaluation dataset: development and production**

An evaluation dataset is the set of test cases combined with a prompt and sent to Claude to see how the prompt performs. The size it needs depends on the stage of work. The Claude Academy course "Claude with Amazon Bedrock" generates three test cases, which work for initial development. The course cautions that production evaluation would need significantly more examples, and that those examples would also need greater variety.